**Session tool runner and environment worker: SDK version for permission policies**

The SDKs' session tool runner and environment worker can serve tool calls for Claude Managed Agents. Move to the latest SDK before you set a custom tool that either one serves to the `auto` or `always_ask` permission policy. An older SDK can run every call, even a denied one. The latest release holds an `ask` call until your code sends its `user.tool_confirmation`, and the types for the new permission fields need that release too.